**I'm adding logging around every desktop call by overriding `execute` in TypeScript. How do I annotate `name` and `input`?**

Annotate `name` as `BetaComputerMemberName` and `input` as `BetaComputerMemberInput`. Those are the types for an `execute` override on a subclass of `BetaAbstractComputerToolset20260801`, the beta computer use class in the Claude TypeScript SDK. Both are exported from `@anthropic-ai/sdk/resources/beta`:

```typescript
import type {
  BetaComputerMemberInput,
  BetaComputerMemberName
} from "@anthropic-ai/sdk/resources/beta";
```

The override has a side effect to plan for. A class that overrides `execute` counts as implementing `type`, `key`, and `hold_key`, so the constructor raises a configuration error unless you pass a `confirm` callable or turn those three tools off with `configs`.